Nadia's logistics app runs several agents within one Managed Agents session on the Claude API, and dispatchers want a status light for each. She has been guessing each agent's state from how recently it sent a message.

Four thread status events report the state directly, and the beta List Events endpoint (`GET /v1/sessions/{session_id}/events`) can filter for them with `types[]`:

- `session.thread_status_running`: the thread has begun executing.
- `session.thread_status_idle`: the thread has yielded and is awaiting input.
- `session.thread_status_terminated`: the thread has terminated and will accept no further input.
- `session.thread_status_rescheduled`: the thread hit a transient error and is retrying automatically.

Every one of them carries `agent_name`, the name of the agent the thread runs, and `session_thread_id`, the thread's public `sthr_` ID. Nadia keys each light on `session_thread_id`, labels it with `agent_name`, and shows the state from the latest event.